**Q: I'm new to this. If I want Claude to check one of my Trello boards for gaps and fill them in, I still need the Trello app open alongside it, don't I?**

You don't. Trello's listing in the Claude marketplace says the Trello connector on Claude can be used to enrich your Trello content without having to open the app. Enriching here means adding to what is already on a board. The listing's example is:

"Review the tasks I have on my wedding planning board and add anything missing."

In that prompt, Claude is asked to go through the tasks already on an existing board and then add the ones that were left out. You make the request in natural language from Claude, once the connector has been configured.